**The upload to claude.ai went through with no errors, so every part of my plugin is working, right?**

A successful upload puts the plugin on your account, but you should still check each component yourself.

- **Skills:** open a chat and ask Claude which skills it has from plugins.
- **Connector:** open the plugin from your plugins page (https://claude.ai/customize/plugins/yours) and add or connect the bundled connector under **Connectors**. A remote MCP server listed in `.mcp.json` works only after that step. On Team and Enterprise plans, an Owner adds the connector for the organization, and members then connect with their own accounts.
- **Agents:** if the plugin has any, start a Cowork task to confirm they load. Chat ignores agents without an error, except in the unified Claude experience that combines chat and Cowork.